Two engineers keep tripping over handoffs: one starts an agent on a change, the other wants to finish it, and both end up pulling the work back onto their laptops. Their manager asks how other teams avoid this.

Ramp CTO Rahul Sengottuvelu described Ramp's setup in Anthropic's "Office Hours with Boris Cherny" interview. With Inspect, Ramp's internal background agent, every PR (pull request) now comes with its own VM (virtual machine), which runs for a little while so that people can take over sessions and collaborate. He said it is all link based and all multiplayer. People sometimes still feel the urge to move back to local development. Ramp's response has been to try giving Inspect the additional tool, repo or dependency that lets them stay a little further in the background. Sengottuvelu noted that Ramp hasn't fully finished this project.